`Anthropic.Bedrock` (C#) and `@anthropic-ai/bedrock-sdk` (TypeScript) are standalone packages of the Anthropic client SDK that add support for Claude in Amazon Bedrock, served on the `bedrock-mantle` endpoint. Each is installed with its language's usual command:

```bash
dotnet add package Anthropic.Bedrock
```

```bash
npm install @anthropic-ai/bedrock-sdk
```

The TypeScript package exports the `AnthropicBedrockMantle` client. C# code brings in two namespaces, through `using Anthropic.Bedrock;` and `using Anthropic.Models.Messages;`, before it creates a client and sends messages.